### Does a failed async summary block future compactions?

*Asked by a Python developer:* My loop tracks one pending background compaction request to the Claude API. If it finishes with no summary, is the conversation stuck uncompacted for good?

**Answer:** No. Background compaction (beta, header `compact-2026-09-04`) summarizes older messages while the conversation continues, and it checks `stop_reason` exactly as the regular compaction loop does. Only `"compaction"` means a block arrived. With any other value there is nothing to swap in, so the full history stays as it was. The finished request no longer counts as pending, which frees your program to start another one.

```python
if pending is not None and pending.done():
    summary = pending.result()
    if summary.stop_reason == "compaction":
        history[:sent] = [{"role": "assistant", "content": summary.content}]
    pending = None
```

Here `sent` is the number of messages the compaction request held. `pending` is cleared whether or not a block came back.